**`age` 1.4.0 as an upgrade prerequisite**

The `age` encryption tool is called by the backup commands in an upgrade of self-hosted Claude Managed Agents. Install version 1.4.0 or later on the machine from which you run the upgrade. The same machine needs the archive of the release you are moving to. Each release of self-hosted Claude Managed Agents is delivered as a `.tar.gz` file.